Suppose an application streams Claude Messages API responses and one of its tools takes a long parameter value. Under the default behavior, the stream can go quiet while that value is generated, because the API buffers a key and its value before sending them as partial JSON chunks. Tool use offers fine-grained streaming of parameter values for this kind of case. You opt in tool by tool, and the name to set on the chosen tool is `eager_input_streaming`.